**I'm scripting the markdown review file for my Claude app's eval. Three backticks around each input is always enough, isn't it?**

Only when no input contains a run of three or more backticks. The fence must be longer than the longest run of backticks inside that case's text, or a line of backticks in the case can close the block early. Compute the fence per case, as in this Python snippet:

```python
import re

def fenced(text):
    longest = max((len(run) for run in re.findall(r"`+", text)), default=0)
    fence = "`" * max(3, longest + 1)
    return f"{fence}\n{text}\n{fence}"
```

An input that holds a three-backtick code block then gets a four-backtick fence.